Aisha spent a week polishing the wording of the question that a model answers about her team's pull requests. She merged a small tweak each day, and with thirty pull requests open, usage credits fell faster than usual.

Her question is a custom classifier in Claude Approvals, the public beta for Team and Enterprise organizations that decides who approves a pull request. Its definition and prompt live in `def.yml` and `prompt.md` under `.claude/classifiers/<name>/`, and each run is billed. After every merged edit to those files, the classifier runs again at each open pull request's next evaluation, such as a push or a rerun. Five separate merges can therefore start several rounds of billed runs.

To start fewer runs, Aisha should gather her edits to `def.yml` and `prompt.md` into one pull request and merge them together.